**Q: I came across something called Intuit Accountant Suite in the Claude marketplace. What is it, exactly?**

Intuit Accountant Suite is a plugin listed in the Claude marketplace. According to its listing, it brings your client books and your firm permissions into Claude, so both the accounting data for your clients and the access rules your firm has set are present in the conversation. The listing goes on to name the work it covers: categorizing and matching transactions, reconciling accounts, closing the books, and running reports. It is meant for people who handle client books, and the listing sends small business owners to Intuit QuickBooks.